The Capital Group plugin for Claude, which brings Capital Group's investment thinking into Claude for holders of a Capital Group Capital Ideas Pro account, lists three tools in the Claude Marketplace. All three names begin with the prefix `research___knowledge_`:

```
research___knowledge_get_document
research___knowledge_get_image
research___knowledge_search
```